**I keep seeing an OpenAlex plugin mentioned for Claude. What is it, and what would I use it for?**

The OpenAlex plugin is listed in the Claude marketplace, and it lets Claude search OpenAlex, which the listing describes as "the free and open index of the world's scholarly research." Along with search, the plugin brings skills that teach Claude three kinds of research work. Claude learns to find literature on a topic, to check reference lists, and to map who works on a field. Someone starting on an unfamiliar subject could use it to gather papers, test a bibliography, or see which researchers are active in that area.